**Does a slow tool call ever time out on Anthropic's side?**

*Hi! My agent kicked off a long job and I answered with `status: "running"`. I keep worrying that the API will give up and treat the call as over if I take too long.*

The Messages API measures no timeout for async tools and holds no connection open while your job runs. An async call, meaning one whose first result had `status: "running"`, counts as running until its final result is present in `messages`. The final result is a `tool_result` block for that call without `status: "running"`.

Only the conversation changes the call's state, and the API doesn't report which calls are running, so your application keeps that list. Async tools need Claude Opus 4.8 or a newer model and no beta header.